**Q: How many documents would I need to cover every Claude Mythos model?**

Four system cards, meaning four pieces of Anthropic's detailed model documentation. Claude Mythos Preview has one to itself, at https://www.anthropic.com/claude-mythos-preview-system-card. Each numbered Mythos model shares a card with the Claude Fable model that has the same version number:

- Claude Mythos 5 appears in the Claude Fable 5 and Mythos 5 System Card.
- Claude Mythos 5.1 appears in the Claude Fable 5.1 and Mythos 5.1 System Card.
- Claude Mythos 5.2 appears in the Claude Fable 5.2 and Mythos 5.2 System Card.

Those three titles start with "Claude Fable", so they are easy to miss when you skim the Claude Platform "Model cards" page for titles that begin with "Claude Mythos".